Many sessions can share one agent in Claude Managed Agents, because agents persist after creation and carry versions. The working pattern is to create once and reference by ID: keep the identifier that creation returns, then supply it whenever a new session is started with `sessions.create`. Code that handles requests should not be making agents at all. Where programmatic provisioning is required, it is done in a setup step, and that step is the place for `agents.create`, which the Python SDK exposes as `client.beta.agents.create`.